To decide which skills a request should run, and in what order, the partner-built Zoom plugin's chaining guide builds a single list. A query needing both REST and webhooks yields `zoom-general`, `zoom-oauth`, `zoom-rest-api`, `zoom-webhooks`; a query needing neither yields only `zoom-general`. OAuth is included whenever at least one of the two needs is present. That one list is returned as both fields of a `SkillChain` by the TypeScript function `chooseRestWebhookChain`.

```ts
export function chooseRestWebhookChain(query: string): SkillChain {
  // ...
  return {
    selectedSkills,
    executionOrder: selectedSkills,
  };
}
```